**Server certificate check: why it exists and what it contains**

The server certificate check applies to every certificate that you issue for a Claude Enterprise MCP tunnel, and it happens before deployment. It has two parts: confirm that the certificate authority (CA) is active on the tunnel, then examine the certificate and its key with OpenSSL 3. The check is needed because the proxy can't detect a certificate that the tunnel doesn't trust. With such a certificate the tunnel stack appears healthy while each request fails.